**Choosing where a remote MCP server is saved in Claude Code**

If a remote MCP server needs headers, OAuth options, or a scope, or if you want it recorded in Claude Code's own configuration, add it with `claude mcp add --transport http`. When you would rather have the server live on your claude.ai account as a connector, with no change to the Claude Code configuration, the command is `claude mcp add --web`. That account-level route calls for a claude.ai login, with v2.1.330+ on Pro, Max, or Ultra and v2.1.332+ on Team or Enterprise.